**Comparison: organization-wide and per-workspace Access Transparency**

Two routes lead to Access Transparency, the record of Anthropic personnel viewing an organization's covered content. They differ in how they start and how far they reach.

| | Organization-wide request | Enterprise Frontier Safeguards or Enterprise Data Controls |
|---|---|---|
| How it starts | The customer contacts its Anthropic account representative | No request is needed |
| What turns it on | Anthropic confirms that the eligibility criteria are met and enables the capability at the organization level | It turns on automatically for a workspace when certain steps are taken there |
| Where it applies | All workspaces | That workspace, on Claude Platform, Claude Platform on AWS or Claude Models on Google Cloud (Anthropic managed) |

Reach is the practical difference. Consider an organization with workspaces for production, staging and research. After organization-level enablement, all three are covered. If the feature is on for production alone, staging and research get no records.

Several things hold on either route. Access Transparency is available only to eligible customers, and the contract terms or the account representative can answer whether an organization qualifies. Neither the Claude Console nor the API offers a way to turn it off.

Delivery is also shared. The events, called `anthropic_access` activities, show up in the Compliance API Activity Feed that the organization already reads, under its existing Compliance Access Key. There is no additional endpoint to call and no additional credential to issue, and current audit, export and SIEM (security information and event management) integrations continue to apply. An organization whose Compliance API is off has to turn it on and create a key in order to receive the events.